`Anthropic::Client` is the entry point of the Anthropic Ruby SDK, published on RubyGems as `anthropic` and added with `bundle add anthropic`. Once `require "anthropic"` has loaded it, `Anthropic::Client.new` builds a client whose `messages.create` method calls the Messages API on Claude Platform. The constant `Anthropic::Model::CLAUDE_OPUS_5_6` selects Claude Opus 5.6, and the reply appears in `message.content`.

```ruby
require "anthropic"

client = Anthropic::Client.new
message = client.messages.create(
  model: Anthropic::Model::CLAUDE_OPUS_5_6,
  max_tokens: 1024,
  messages: [{ role: "user", content: "Hello, Claude" }]
)
puts(message.content)
```